Attributing an entry from `GET /v1/compliance/activities` in the Claude Compliance API starts with the kind of performer, since a user, an API key and an identity provider are described by different fields. That kind is stored in `actor.type`. Its documented values are `scim_directory_sync_actor`, `system_actor`, `anthropic_actor`, `unauthenticated_user_actor`, `admin_api_key_actor`, `api_actor` and `user_actor`. Branch on it, then read the matching fields. When an unknown actor kind or activity `type` turns up, let it through, and skip any unexpected fields, so the integration keeps working as new activity types ship.